Nothing has to be looked up before a Claude Enterprise reviewer lists every session across the organization with the Compliance API. A preliminary call matters only when the goal is the cloud sessions of certain users: the remote session list filters by user ID, whereas the local list, for sessions that ran on users' machines, cannot be filtered by user. The endpoint to call first for those IDs is List organization users.